"Hide any plugin whose author listed no components" seemed a harmless rule for a brewery group's internal tool directory. One morning it hid every plugin the company had.

The directory reads from the Plugins API, available to Claude Enterprise organizations, and the brewery encrypts its data with a customer-managed encryption key. While that key is unavailable, the encrypted fields can be `null` on every plugin and every version in a response. The fields are `display_name`, `description`, `manifest_version`, `release_notes`, and `components`. A `null` in one of them therefore does not show that nothing was declared. It may only mean the value could not be returned.

The request itself normally succeeds, so the status code gives no warning. The developer changes the rule to treat `null` in those five fields as "unknown" and stops overwriting stored values with it. Once the key is restored, the directory can fetch the real values again.